**Q: Should I write my own retry logic for agents inside a Claude Managed Agents workflow run, or does the platform retry until it works?**

The platform doesn't retry until success. When an agent in a workflow run (beta) fails, the server usually runs that agent one more time, on a new thread, while the run's other agents keep working. "Usually" matters here: the retry isn't guaranteed in every case. If the agent fails again, the decision passes to the workflow program, which the session's agent wrote. The program can handle the failure or let it end the run. You influence that choice by guiding the session's agent on what a run does when an agent fails. A handled failure can leave the run ending `completed`, so also have the agent report what failed.